**Troubleshooting: an invited person can't get into a Claude artifact**

This entry covers email invitations to Claude artifacts (beta; Pro, Max, Ultra, Team, and Enterprise plans).

*The email never arrived.* A missing Claude account isn't the cause, since the invitation email goes out to people without one. The person may have unsubscribed, an earlier email to that address may have bounced, or a daily sending limit may have been reached. The message is in English, which helps when they search their inbox.

*The page says "This invitation isn't available."* The normal path is to open the email from Claude, click "View invitation," sign in to an existing Claude account in a web browser (a different email address is allowed), and click "Accept and open" or "Accept with this account." If this message appears, the person should sign in with the address that received the invitation.

*The invitation is more than a month old.* Pending invitations expire after 30 days. Accepted ones have no expiry, so age alone doesn't explain a lockout for someone who already accepted.

*The person accepted earlier and now can't open the artifact.* On Team and Enterprise plans, an owner may have turned off email invitations. Guests stay blocked until the setting is on again. Their accepted invitations aren't deleted, and the 30-day clock on pending ones keeps running from the send date. One group is exempt: colleagues invited at a domain your company has verified keep access while signed in to another organization under your parent organization, provided "Email invitations within your parent organization" is on.

*No more people can be invited.* Each artifact allows 50 invitees from outside your organization, and pending invitations count toward that number along with accepted ones.